`image.dispatcherDigest` and `image.sandboxDigest` pin the two images of the `cma-sandboxes` chart, which runs Claude Managed Agents sandboxes on Kubernetes. Set them to the digests listed in the release's notes and the cluster pulls exactly those images; omit them and it pulls by the release's version tag. The neighbouring settings `image.registry` and `image.tag` apply only when the cluster pulls from a mirror or runs images you built, and `image.tag` is needed only when the tag differs from the release's version.